A missing readable name on a skill usage row has several possible causes. The skill may come from an Anthropic-provided plugin. It may be an organization skill or plugin that was deleted or whose name otherwise can't be found anymore. The row's `skill_name` may already be a display name, or the organization may not have display-name resolution enabled. Members' own skills usually lack one as well. Under any of these conditions, the Claude API's Get Skill Usage endpoint (`GET /v1/organizations/analytics/skills`), which serves Claude Enterprise organizations with a `read:analytics` key, returns null in `skill_display_name`.